# Self-Check: Read the Session Stream

The events below come, in order, from the session stream of a Claude Managed Agents multiagent session (beta). That stream is the primary thread, where the coordinator agent runs, and it also reports on the separate threads of subagents. Interpret each event before reading the answers.

1. `session.thread_created`, `agent_name` is "Indexer", `workflow_run_id` is `null`
2. `agent.thread_message_sent`, `to_agent_name` is "Indexer"
3. `session.thread_status_running` for Indexer
4. `session.thread_status_rescheduled` for Indexer
5. `agent.thread_message_received`, `from_agent_name` is "Indexer"
6. `session.thread_status_terminated` for Indexer

Bonus: Indexer runs on a different model from the coordinator. How does its work count against the budget?

**Answers**

1. A new thread exists, identified by `session_thread_id`. The `null` shows that it is not part of a dynamic workflow run, whose threads carry the run's id in that field.
2. On the primary stream, this is the coordinator sending a task or follow-up. `to_session_thread_id` gives the target thread and `content` gives the message.
3. Indexer's thread began activity. This event and the next both include `session_thread_id` and `agent_name`.
4. The thread met a retryable error and is being rescheduled.
5. A message reached the coordinator from the thread in `from_session_thread_id`. It may be a report or a question, so read `content`.
6. The thread terminated. Possible causes include archiving and an unrecoverable error. The event also fires when an advisor consultation thread, used by a model that the primary thread consults mid-turn, ends its consultation.

Bonus: Indexer's consumption is priced at its own served model and counts toward the one cap that all threads share. It has no cap of its own.